**With programmatic tool calling in the Claude Messages API, can I answer a slow tool call from Claude's code with a "still running" result and finish it later?**

No. Look at the `tool_use` block's `caller` field. If it names code execution, Claude's code made the call, and such a call can't be async. Answer it with a final result rather than a running result, which is the async tools way of reporting work in progress.

Other async calls in the conversation can still report back. A late result of another call can go in the same `user` message as that final result. While the run of Claude's code is unfinished, the message can contain only `tool_result` blocks.